**35+ controllers, from audio to AI companion**

At 35+, the count given by the Zoom plugin's zoom-meeting-sdk-windows skill covers a wide range of meeting functions: audio and video, chat and recording, participants and screen sharing, breakout rooms and webinars, Q&A and polling, whiteboard, captions, AI companion and others. What is being counted are the feature controllers of the Zoom Meeting SDK for Windows, the native C++ SDK for embedding Zoom meetings in Windows desktop applications.